**Upsert or overwrite for recent days?**

*We re-pull the last few days of Claude Enterprise Analytics API cost and usage reports every morning. A teammate says upserting on date plus product is safe. True?*

It isn't. Overwrite those days completely. Recent usage can first arrive in a row with `product: null`, meaning it isn't yet attributed to a known product. A later data refresh assigns it a product, and a user if there is one. Suppose some cost lands under null on Monday and under `claude_code` on Tuesday's pull. An upsert writes the `claude_code` row but can leave the stale null row in place, and the same cost is then counted twice. Delete what you stored for each re-requested day and insert the fresh response.